`control`, `status`, `review_date` and `previous_status` are fields of the Anthropic Compliance API's `org_security_control_attestation_updated` activity, and each is copied unchanged when mapped to the Open Cybersecurity Schema Framework (OCSF) 1.6.0. `control` goes to `entity.uid`. `status`, the attestation's value, goes to `entity.data.status` and never to `status_id`. `review_date`, the attestation's end date, goes to `entity.data.review_date`. `previous_status`, the value before the change, goes to `unmapped.previous_status`. Absent or `null` fields are omitted, as in this sample excerpt:

```json
{
  "entity": {
    "uid": "mdm_chat_required_organization",
    "data": { "status": "completed" }
  }
}
```